Subscribe to `session.status_idled` to hear when a Claude Managed Agents agent is waiting on you for a tool approval, a custom tool result or the next message. It also fires when the session pauses at its budget. With async tools, it might not fire for a call that waits on you. This Python SDK snippet fetches the session and passes it to your own `notify_user` function.

```python
event = client.beta.webhooks.unwrap(raw_body, headers=headers)
data = event.data
match data.type:
    case "session.status_idled":
        session = client.beta.sessions.retrieve(data.session_id)
        notify_user(session)
```